Customers who want tools beyond the agents Qonto builds can link their Qonto data straight to Claude. By Qonto's account in Anthropic's case study, one user has Claude turn a meeting transcript into a Qonto quote that is sent to the client. A different user, within weeks of launch, built live indicators for cash, burn and runway after sorting flows across eleven business categories, and some customers built subscription-audit dashboards. The connection that makes these possible is Qonto's Model Context Protocol (MCP) server.